When a Claude Managed Agents session on Claude Platform on AWS has worked for 6 hours without receiving a user event, it does not carry on until it is reauthenticated. Any event with the user role, sent to that session, satisfies the requirement. Developers moving long unattended workloads over from first-party Claude Managed Agents should plan for this difference, which is called autonomous-session reauthentication and caps autonomous running at 6 hours.